An employee blocked from a Gmail message or a Docusign document stays blocked when going through Claude, because each tool's existing permissions carry over. Access is bounded twice: by what the linked account may view, and by whether an enabled workflow actually needs the data. Before anything runs, the owner is shown which tool is involved, and any tool can be disconnected from Settings. These are the access rules Anthropic states for Claude for small business.